State detection is the first check in the math reference (`references/math.md`) of Anthropic's `k12-lesson-plan-creation` skill for Claude for Teachers. Before asking the teacher anything, Claude is told to scan the conversation for a state signal: a state name, the phrase "I teach in [state]", or state-specific codes such as TEKS, SOL, OAS or CA-CCSS. If one is found, Claude stores it as state = [state name], passes it as the jurisdiction in the Learning Commons Knowledge Graph standard lookup, and updates the default standards framework to match.